**MCP tunnels, the MCP connector and Agent Skills are marked "No"**

MCP tunnels (`/v1/tunnels`), a research preview on Claude Platform, are ineligible for HIPAA readiness and for zero data retention under Legacy ZDR or Enterprise Frontier Safeguards ZDR (EFS ZDR, in beta). Two other features share that rating: the MCP connector, used through `mcp_servers` on `/v1/messages`, and Agent Skills, used through `/v1/skills` or `skills` on `/v1/messages`. Skill data and MCP connector data are retained according to Anthropic's standard policy. Don't rely on the API to block these features.